**Comparison: proposing and applying changes in Windsor.ai for Paid Media**

Windsor.ai for Paid Media, a plugin in the Claude marketplace, can alter ad accounts as well as read them. Its listing says that it can set budgets and bids and that it can add negative keywords on Google Ads. A negative keyword is a term that stops an ad from showing for matching searches. Three of the plugin's commands look for things to improve, and they differ in scope and in whether they apply a change.

| Command | Scope | What it finds or produces | Does it apply changes? |
|---|---|---|---|
| `/optimization-review` | Every connected ad account | A numbered list of proposed changes | Never; it is read-only |
| `/search-terms` | Google Ads | Search terms that spend without converting | It pushes them as negative keywords after the user confirms |
| `/wasted-spend` | All connected ad platforms | Ad spend that is not converting | It fixes the spend after the user approves |

Only `/optimization-review` is described by the listing as "safe to run as a scheduled task because it never applies anything." The command stops at its list of proposals.

The other two commands act, and both wait for a person first. With `/search-terms`, nothing becomes a negative keyword until the user has confirmed. With `/wasted-spend`, the fix follows the user's approval. Their reach also differs: `/search-terms` concerns Google Ads search terms alone, while `/wasted-spend` looks across all the ad platforms that are connected.